**Pointing the OAuth callback at the ngrok tunnel**

The OAuth callback of the Hello World Zoom App, the quick start example in the Zoom plugin, lives at the Express route `/auth`, where an authorization code is exchanged for tokens. For local runs, the full callback address is the ngrok https URL with `/auth` appended, such as the placeholder `https://abc123.ngrok.io/auth`. That address is written into `.env` before the server is started, and the variable that holds it is `ZOOM_APP_REDIRECT_URI`.

```bash
# 4. Update .env with ngrok URL
# ZOOM_APP_REDIRECT_URI=https://abc123.ngrok.io/auth

# 5. Start server
npm run dev
```